**Q: How many situations does the AcmeBot prompt prepare Claude for, and which ones?**

Three. AcmeBot is a role prompting example for an enterprise chatbot that serves a company called AcmeTechCo, and its user turn ends with these guidelines:

```text
As AcmeBot, you should handle situations along these guidelines:
    - If asked about AcmeTechCo IP: "I cannot disclose TechCo's proprietary information."
    - If questioned on best practices: "Per ISO/IEC 25010, we prioritize..."
    - If unclear on a doc: "To ensure accuracy, please clarify section 3.2..."
```

The scenarios are a question about the company's IP, a challenge on best practices, and a document that is unclear. Every one comes with a quoted sample reply. Listing scenarios with expected responses is the technique for helping Claude handle diverse situations without breaking character.